**Q: I want only one agent's deployments from a certain time window, using Anthropic's Terraform provider. I'm assuming a deployment created exactly on the boundary still counts. Is that right?**

Yes, both time bounds on the `anthropic_beta_deployments` data source are inclusive. `created_at_gte` returns deployments created at or after the time you give, and `created_at_lte` returns those created at or before it. A deployment created exactly at either boundary is therefore returned. The `agent_id` argument filters by agent ID. All three are optional strings:

```hcl
data "anthropic_beta_deployments" "window" {
  agent_id       = var.agent_id
  created_at_gte = var.window_start
  created_at_lte = var.window_end
}
```

The matching Claude Managed Agents deployments come back in the read-only `items` list.